The agent-advisor pairing check in Claude Managed Agents (beta) runs when the agent is saved and answers an invalid pair with a 400. It applies two conditions to the advisor, the model that the primary thread consults mid-turn. First, the advisor model must meet a minimum capability bar. Second, the agent's own model must not be more capable than the advisor. Equal capability satisfies the second condition, so two equally capable models can pair.